# Troubleshooting: Claude Code Stop Hooks That Block Too Little or Too Much

A `Stop` hook runs when the main Claude Code agent finishes responding and can block the stop so that Claude continues. These are common surprises.

**The hook blocked, but the turn ended after several rounds.**
Claude Code limits consecutive continuations to 8. After stop hooks have continued the turn eight times in a row, it overrides the next block and ends the turn. If your workflow needs more rounds, raise the limit with `CLAUDE_CODE_STOP_HOOK_BLOCK_CAP`.

**The hook blocked far more than eight times in one turn.**
The count goes back to zero whenever Claude calls a tool, so blocks separated by tool calls don't add up to the cap. If the condition can never be met, the hook needs its own exit. Read `stop_hook_active` from the input, which is `true` when Claude Code is already continuing as a result of a stop hook, or process the transcript to decide when to give up.

**The block was ignored on a structured output run.**
When Claude returns structured output that matches your JSON schema, the `Stop` hook does run. The turn can still end, whether the hook blocks or returns `additionalContext` (the field for non-error feedback).

**The script exits 2, but Claude doesn't see the explanation.**
With exit code 2, Claude receives the stderr message as the reason to continue, just as it would receive the `reason` field of a JSON block. This holds for `Stop` and `SubagentStop` alike. Check that the Bash script redirects its text to stderr:

```bash
echo "The tests still fail. Fix them before you stop." >&2
exit 2
```